**What comes back after a successful organization webhook update**

After a Claude API organization webhook endpoint is updated successfully, the 200 response describes the endpoint with nine fields: `id`, `created_at`, `description`, `disabled_reason`, `enabled_events`, `name`, `state`, `updated_at` and `url`. Together these make up a `BetaOrganizationWebhookEndpoint` object. A `404` arrives instead when the request lacks `anthropic-beta: webhooks-2026-10-07` or when Anthropic has not yet turned the beta on for the organization. Organizations with HIPAA readiness enabled cannot use the feature.